To register a receiver without an input error, supply a `url` that follows the endpoint field rules and at least one accepted event type. This Python SDK example subscribes to encryption key events:

```python
client = anthropic.Anthropic()

endpoint = client.beta.organization.webhooks.create(
    url="https://example.com/anthropic-webhooks",
    name="Key events",
    enabled_events=["external_key.failed", "external_key.recovered"],
)
```

A rule-breaking `url` or a create call with no event types is refused with an explanation of the problem. An unaccepted type in `enabled_events` is refused with the list of accepted ones. Claude API organization webhooks (beta) use `400` for all three.